A director of infrastructure wants to know whether nights are getting easier for the rotation, and he wants numbers he can compare from one week to the next.

The weekly handoff that Claude writes under the `handoff` skill in Anthropic's On-Call Kit carries those numbers under "On-call health", which the skill calls the required weekly metric. It reports incidents and pages versus last week, split by business-hours and off-hours. It also gives false pages, whether the trend is up or down, and the rubber-stamp fraction, which is the share of diagnoses acted on with no recorded verification step.

On-call health is how the whole setup is measured over time, with `eval/replay.md` as the reference. For that reason the skill tells Claude to "never omit it and never soften it", so the director should find it in a bad week as well as a good one.